**How a command execution call is structured**

To execute a command, a Claude Code agent needs to supply only the command text. It can add a time limit in milliseconds, a short explanation of 5 to 10 words, and a flag asking for background execution. In the Python Agent SDK these values form the input of the `Bash` tool, under the keys `command` (required), `timeout`, `description` and `run_in_background`.

```python
{
    "command": "pip install claude-agent-sdk",
    "timeout": 120000,
    "description": "Install the Claude Agent SDK package",
    "run_in_background": False,
}
```